# Briefing: Error Codes with Details Objects in the Claude API Beta Reference

In the Claude API's Beta reference, an error details object is a small object whose `error_code` names one specific error. This briefing groups nineteen of those codes by theme.

**Credentials account for seven codes.** Three concern hosts: `credential_host_in_use`, `credential_host_not_allowed` and `credential_host_restricted`. The other four are `credential_already_exists`, `credential_auth_required`, `credential_limit_exceeded` and `credential_read_only`.

**External keys account for two.** They are `external_key_not_found` and `external_key_provider_mismatch`.

**GCP (Google Cloud) projects account for two.** They are `gcp_project_controlled_by_another_organization` and `gcp_project_not_verified`.

**MCP servers account for two.** The code `mcp_server_name_invalid` belongs to `BetaMCPServerNameInvalidErrorDetails`, and `organization_mcp_servers_disabled` belongs to `BetaOrganizationMCPServersDisabledErrorDetails`.

**Six codes fall outside those groups.** Each has its own details type:

| Code | Details type |
|---|---|
| `ip_not_in_allowed_range` | `BetaIPNotInAllowedRangeErrorDetails` |
| `organization_not_enrolled_in_beta` | `BetaOrganizationNotEnrolledInBetaErrorDetails` |
| `region_not_supported` | `BetaRegionNotSupportedErrorDetails` |
| `remote_sessions_not_enabled` | `BetaRemoteSessionsNotEnabledErrorDetails` |
| `request_body_timeout` | `BetaRequestBodyTimeoutErrorDetails` |
| `storage_in_use` | `BetaStorageInUseErrorDetails` |

Type names follow a visible pattern: `Beta`, then the words of the code run together, then `ErrorDetails`. Abbreviations such as IP, MCP and GCP are capitalized in the type name and lowercase in the code. Two codes start with `organization_`, one about MCP servers and one about beta enrollment, so a prefix match on that word would catch both.